`ZoomVideoSDKErrors` codes 4 through 7 in the Zoom Video SDK for Windows cover memory, DLL and parameter failures, according to the Zoom plugin's "Common Issues" guide. Memory_Error (4) means a memory allocation failed, and the advice is to check system resources. Load_Module_Error (5) means a DLL failed to load, so the developer should check that the DLLs are present. UnLoad_Module_Error (6) means a DLL failed to unload, and the guide lists no solution for it. Invalid_Parameter (7) signals a bad parameter; NULL pointers and HWNDs (window handles) are the things to check.